**Q: Can Claude's charts pull in a map or a web font? Which sites do I have to allow in a third-party (3P) Claude Desktop deployment?**

They can, given the right network allowance. Claude Desktop v20.3155.1 (2026-12-24) changed the charts and diagrams that Claude draws in 3P deployments so that they could load libraries, maps, and fonts from five sources:

- cdnjs
- jsDelivr
- unpkg
- esm.sh
- Google Fonts

The condition is the `allowedEgressHosts` setting. It must be `*`, or it must list those sites. If your organization keeps a restricted list and a chart needs a library from jsDelivr or a typeface from Google Fonts, add the site to `allowedEgressHosts`.